**Deny entries and symlinked home directories in Claude Code**

Deny entries are the first thing to update when fixing Claude Code sandbox writes for a home directory behind a symlink. Every deny entry that matches an allowed path, contains one, or is inside one needs its real path added beside it; otherwise the sandbox may not enforce the entry. Review `denyRead`, `denyWrite`, `credentials.files`, and the `Read` and `Edit` deny rules in each settings file. Within a permission rule, begin the real path with `//`. For a home directory whose real path is `/data/you`:

```text
Read(//data/you/work/secrets/**)
```